**Easy to revoke, not restored by a redeploy**

Cutting Anthropic off from an Amazon S3 bucket built with CloudFormation costs you neither the bucket nor its key, but you can't reverse it by running the template again. Anyone who later wants a Claude workspace on that bucket should reach the Anthropic account team before selecting it. For Enterprise Frontier Safeguards (EFS, in beta), the revocation is a stack deletion. Setups with fixed role names use a stack called `anthropic-storage-<organization ID>`; otherwise it's `anthropic-storage-<RoleDigest>`. Your deploy command shows which.